Three questions test a disclosure of AI use on a project done with Claude or another tool. Does it say specifically what the AI was used for? Does it describe how a human reviewed the work? Can the reader tell who is accountable for the final product? A disclosure that answers yes to all three has the characteristics of a strong AI diligence statement, the written acknowledgment of AI's role in a person's work.